**The compliance log shows our agent's guest policy was switched to "allow". So it now has unrestricted access in our Slack Connect channels too?**

It doesn't. In Slack Connect channels, "allow" grants no more than "channel" access, meaning the agent responds using only that channel's own content and configuration.

The field you're reading is `guest_policy` on the Compliance API's `ccr_agent_updated` activity. It gives the Claude Code agent's response policy, after the update, for Slack channels that include guest users and for Slack Connect channels shared with other organizations. Its values are "allow", "restrict", "channel" and "default". The last one means the update removed the agent-specific policy, so the agent inherits the surrounding default. An entry carries `guest_policy` only when that update changed the policy.